A legal duty to retain records, an exigent risk of serious harm, or a violation of Section D.4 of Anthropic's Commercial Terms of Service (or equivalent terms in another applicable customer agreement with Anthropic) can each lead Anthropic to keep specific records. Those records are held under Anthropic-managed encryption instead of the customer's key. For customers with customer-managed encryption keys (CMEK), these three narrow cases make up limited preservation outside the key.